With adaptive thinking on the Claude API, the amount of thinking is not a constant. Claude determines its thinking allocation dynamically, so the number of thinking tokens in one response says little about the number in the next. Whatever the count turns out to be, those tokens are part of `max_tokens`, are billed as output tokens, and take up room in the context window.